Unified Claude, the one experience for chat and Cowork that Anthropic made generally available for Claude Enterprise, does not replace the existing setup in every organization. Anthropic's Claude changelog lists three cases: organizations with zero data retention for Claude Code, with HIPAA, or with customer-managed keys stay on their current setup.